A reconciliation difference that comes back repeatedly calls for investigating the process issue beneath it and fixing that issue. One that simply stays open should be tracked until it is resolved instead of being rolled into the next period without end. The reconciliation skill in the finance plugin of Anthropic's knowledge-work-plugins GitHub repository names the first practice "Root cause analysis" and the second "Follow-through".